**Q: To cost our Claude eval, I was going to eyeball prompt lengths and convert them to tokens. Good enough?**

A: Skip the eyeballing, because measured counts are available. Open a recent results file from the eval and add up the `usage` fields for all cases. If the eval has never been run and no results file exists, do a small sample run and take the `usage` values from that.

One item is easy to miss. In a model-graded eval, where a judge model scores each output, the judge's calls belong in the total alongside the calls made by the Claude app under test. Multiplying the summed tokens by your provider's per-token prices gives the cost of one pass at one rep.